Anthropic's pre-built Agent Skills cover common document tasks in four formats: PowerPoint, Excel, Word and PDF. A Skill is a package of instructions and optional resources that Claude uses when it is relevant, and these ones come ready-made from Anthropic. They are available on claude.ai, on the Claude API and on some cloud platforms.